To list iOS Simulator calls that Claude Code's permission policy blocked, filter Claude Code's tool decision events for `decision: "reject"`. The mobile simulator action event, `claude_code.host.mobile_simulator.action`, which Claude Code v2.1.213 or later exports over OpenTelemetry for Claude Desktop's simulator tools, won't answer that question. It reports `"accept"` in all cases, including a call that the simulator tool turned down because the user hadn't allowed the device. The attribute holding that fixed value is `sdk_host.decision`.